Charging a Claude Messages API request to your customer rather than to your own organization has two preconditions: the customer has linked an Anthropic organization to the user profile named in the `anthropic-user-profile-id` header, and has allowed your organization to bill it. When either is missing, the request is rejected and you are not charged. This option is currently unavailable in Message Batches. It is selected with `{"type": "billing_policy", "bill_to": "user_profile"}` in the optional `billing_policy` parameter from the beta reference, whose default of `"bill_to": "self"`, like leaving it out, means usual billing.